**The scoring rubric in LLM-based grading**

In LLM-based grading, a large language model (LLM) such as Claude acts as the evaluator of generated summaries, and a scoring rubric gives it the standard to apply. The rubric isn't fixed: it can be tailored to what a particular project needs. Typical factors for it to assess include accuracy, completeness and coherence. A developer who summarizes legal documents with the Claude API can add this method to the empirical evaluation that determines whether a summarization prompt is ready for production.